Inside a literature-review tool for chemists, a single variable named `current_stage` tracks progress: each start overwrites it and each end clears it. It works in every test so far.

The stages are phases of a workflow run, part of dynamic workflows in Claude Managed Agents (beta, `managed-agents-2026-04-01`). `workflow_run.created` carries `phases`, the list the workflow declares, which can be empty. Today that list holds all of a run's phases, and they run one at a time, in order, each at most once. The API doesn't promise any of this.

Safer code keeps a collection of open phases and pairs each `workflow_run.phase_ended` with its start through `phase_started_id`, never by position. It should also tolerate several phases open at once, a started phase that is absent from `phases`, and listed phases that never start. Those send no event at all, and they can occur even in a run that completes.